A user of Jamal's coding-help app has a limit that Anthropic placed on their account's profile, and the user asks whether there is anything they can do to lift it. Jamal needs to know when he can answer yes.

In the User Profiles API on the Claude platform, such an unresolved limit is an enforcement action, and `UserProfileEnforcementActionNextStep` gives the next step on it:

```
UserProfileEnforcementActionNextStep = "verify"
```

The value `verify` means that the end user can clear the enforcement action by passing an identity check. When Jamal reads `verify`, he can tell the user that this route is open. More values may be added, and a value that his code does not recognize should be read as `null`. An unfamiliar string therefore must not be treated as if it were `verify`.